# Updating a Managed Agents agent on Amazon Bedrock

Claude Managed Agents stores an agent's configuration, including its name, model, system prompt and tools, as an `agent` resource. On Amazon Bedrock, that resource is changed with the beta Update Agent endpoint, `POST /anthropic/v1/agents/{agent_id}`, served from `https://bedrock.$AWS_REGION.amazonaws.com`. The path parameter `agent_id` is the unique identifier of the agent being changed. A successful call returns a `BetaManagedAgentsBedrockAgent` object, which represents a Managed Agents agent on Amazon Bedrock.

The request body has ten parameters: `description`, `mcp_servers`, `metadata`, `model`, `multiagent`, `name`, `skills`, `system`, `tools` and `version`. None of them is required. A configuration field that is left out of the body keeps the value that the agent already has, so a request only needs to carry what should change. Renaming an agent, for example, takes a body containing just `name`.

Leaving a field out and clearing a field are different operations, and not every field can be cleared. The two free-text fields can: sending null for `system`, the system prompt, removes it, and sending null for `description` does the same. Their size limits differ widely. A system prompt may run to 100,000 characters, while a description stops at 2,048.

Two fields can never be cleared. The human-readable `name` must be non-empty and between 1 and 256 characters long. The `model` field is a full replacement: whatever is sent takes the place of the previous model setting. Both stay as they were when omitted, which means that an update can change an agent's name or model but cannot leave the agent without one.